A general counsel is tidying up at the end of the year. He has three chores in his department's legal system: remove a departed colleague's access, change something on the subscription bill, and clear out several hundred old records at once. He asks whether Claude can take them off his hands.

With the Sandstone connector, the answer is no for all three. Sandstone is a system for legal requests and documents, and its connector for Claude has stated limits: Claude cannot change who has access to the workspace, touch billing, or delete records in bulk. Those chores have to be handled outside the connector.

Claude can still help him elsewhere. It can look up requests, tasks, documents, companies, people and teams, and it can create and update requests, tasks and comments if he allowed that when connecting.